**Q: I've sat through some painful vendor integrations over the years. How did it go when CodeRabbit wired Claude into its product?**

Smoothly, according to Anthropic's case study on CodeRabbit. The case study credits two things on Anthropic's side: its modern SDK (software development kit) architecture and its clear API specifications. Together they allowed CodeRabbit, an AI code review platform, to integrate Claude's capabilities rapidly. The speed did not come at the cost of stability in this account, since CodeRabbit is described as maintaining reliable infrastructure and consistent performance at scale. For a sense of that scale, the same case study says CodeRabbit processes millions of pull requests monthly with Claude.